**Plugin version history in the Claude Plugins API**

A Plugin in a Claude Enterprise organization can have several versions, and the Claude Plugins API exposes them through one read endpoint, List Plugin Versions:

```
GET /v1/organizations/plugins/{plugin_id}/versions
```

The single path parameter, `plugin_id`, is the Plugin's ID, which carries the prefix `plugin_`, as in `plugin_01JyHfbRkZvD1gW7oTqXc3Ne`.

Versions come back newest first. That ordering has a fixed anchor: the very first item on the first page of results is the same version that the Plugin's `latest_version_id` field points to. Reading further down the list, or onto later pages, moves back through older versions.

The response body has two top-level fields. `data` is an array of PluginVersion objects, and `next_page` holds a pagination token or null. In the documented example response, a version identifies itself with `type: "plugin_version"` and an `id` that begins with `pluginver_`. It links back to its Plugin through `plugin_id` and describes itself with `display_name`, `description`, `manifest_version` (for example "1.2.0") and `release_notes`. The remaining fields in that example are `reach` (shown as "contained"), `created_at`, `created_by`, `components` and `content_scan`.

Access depends on the kind of organization. The whole Plugins API, List Plugin Versions included, is offered to Claude Enterprise organizations only. Claude Platform (Claude Console) organizations cannot use it, and neither can organizations that have HIPAA readiness enabled.